The word `latest` in this Claude API error is misleading:

```text
messages.{i}.content.{j}: `thinking` or `redacted_thinking` blocks in the latest assistant message cannot be modified. These blocks must remain as they were in the original response.
```

The offending block can sit in any assistant turn of the conversation. The error means that a thinking block was edited, put in a different order, or dropped from a run of blocks. Resend every assistant turn in exactly the form it arrived, and include the `redacted_thinking` blocks.